"What would a lazy agent do?" is the question to put to every eval case for a shopping or merchant agent, and the case is then pinned against that shortcut. Each behavior the suite pins also needs a counter-case in which the behavior would be a mistake. Ids must be real ones, an `expected` field is used whenever it can settle the result, and a rubric's PASS text and FAIL text must be mutually exclusive. These are the authoring rules in the commerce-builder command `/author-commerce-evals`.